**Q: New to using Claude for finance work. I want to look at real estate investment trusts as a whole, so should I just type "Analyze all REITs"?**

That prompt is too broad. Give Claude a small first batch and name the companies in it by ticker, for example:

```
Analyze these 5 industrial REITs first: PLD, DRE, FR, TRNO, STAG.
```

This version narrows the request to one type of REIT (real estate investment trust) and to five specific names. Review the initial results Claude returns for that group, and then proceed with additional groups. Working through REITs this way avoids the overwhelming output or outright failure that a request covering 50 or more companies can cause.